**We use Claude Platform on AWS. Do I list Managed Agents deployments at `api.anthropic.com` with a bearer token like everyone else?**

On Claude Platform on AWS, both the host and the authentication differ. The request goes to a regional `aws-external-anthropic` address and is signed with AWS Signature Version 4 using your AWS credentials:

```bash
curl https://aws-external-anthropic.$AWS_REGION.api.aws/v1/deployments \
    -H 'anthropic-version: 2026-10-21' \
    -H 'anthropic-beta: managed-agents-2026-04-01' \
    --aws-sigv4 "aws:amz:$AWS_REGION:aws-external-anthropic" \
    --user "$AWS_ACCESS_KEY_ID:$AWS_SECRET_ACCESS_KEY" \
    -H "x-amz-security-token: $AWS_SESSION_TOKEN" \
    -H "anthropic-workspace-id: $ANTHROPIC_AWS_WORKSPACE_ID"
```

The `--aws-sigv4` and `--user` options handle signing. The session token travels in `x-amz-security-token` and the workspace ID in `anthropic-workspace-id`. The version header and the Managed Agents beta header are sent as well.